**Refusal fallback middleware and 429 or 529 on a fast retry**

The refusal fallback middleware in the Claude SDKs retries refused requests on another model (client-side fallback). It has one recovery step for fast mode. If the fallback entry omits `speed`, the retry of a fast mode request goes out at `"fast"`; should that retry get a 429 or 529 error, the middleware sends it a single additional time with `speed` removed. Entries that set `"fast"` explicitly are excluded from this step and stay fast only.